`context_management.compact_20260112` is an example of an entry inside a Claude model's `capabilities` object that can be `None`. In the Anthropic Python SDK, confirming that `capabilities` itself exists on a Models API model object is therefore not always enough, since some nested entries may still be `None`. Such an entry deserves its own check:

```python
m = client.models.retrieve("claude-opus-4-8")
if caps := m.capabilities:
    entry = caps.context_management.compact_20260112
    if entry is None:
        print("entry is None")
```